Noor circulated an analysis of her retail company's Claude usage to the regional managers and got no replies. She would like to know whether anyone opened it before she books a meeting about it.

The Compliance API logs those opens. The analysis is a Smart Report, and `GET /v1/compliance/activities` returns a `claude_insights_report_viewed` activity, with a `report_id`, when the report is viewed or downloaded in its default rendering. That rendering identifies no member of the organization. The optional `admission_arm` says how the viewer was admitted: `"admin"`, `"delegate"` for a member allowed to run reports on a limited scope, `"share_recipient"` for a member the report was shared with, or `"unspecified"`. Noor looks for `"share_recipient"`.

Views and downloads of the rendering that attributes findings to individual members are recorded separately, as `claude_insights_report_attribution_viewed`. A full readership count needs both types.